**Q: I've always understood `used_percentage` in the Claude Code status line as tokens divided by the model's context size. My numbers no longer match that. Did I get it wrong?**

You had it right for versions before Claude Code v2.1.336, when `context_window.used_percentage` was a percentage of `context_window_size`. From that version on, in a local session the field is `total_input_tokens` expressed as a percentage of your auto-compact window. The denominator goes back to `context_window_size` only when auto-compact is off. That explains the mismatch: with auto-compact on, the figure your status line script receives is measured against the auto-compact window rather than the model's whole context window.